**Interactive or `-p`: choosing a session for a Claude Code `/goal` with long background tasks**

A goal set with `/goal` may depend on subagents or background shell commands that run for a long time. A check-in is Claude Code's prompt to Claude to look over those tasks and fix or stop any that are stuck; it requires v2.1.234 or later. The session type decides how check-ins arrive.

**Common to both.** When background work completes, its result reaches Claude as a fresh turn without a prompt from you. A check-in that has come due can also be delivered when a turn ends with the work still running.

**Choose an interactive session if tasks may stall while Claude has nothing else to do.** From v2.1.236, Claude Code starts a turn itself in an idle interactive session to deliver the check-in, without waiting for your next message. If the background work turns out to have stopped with no result reported, Claude Code asks Claude to carry on toward the goal.

**Choose a non-interactive session if you need one scripted invocation.**

```bash
claude -p "/goal CHANGELOG.md has an entry for every PR merged this week" --permission-mode auto
```

In this mode the end of a turn is the sole delivery point, and idle check-ins do not occur.

**Check the version before relying on the timing.** On v2.1.239 and later, the waits between check-ins lengthen for both delivery methods. Before v2.1.239, only idle check-ins backed off, while a check-in delivered at a turn end repeated at the first interval, 30 minutes by default. Since `-p` runs get only turn-end check-ins, they saw no backoff on those older releases.